The values 0.999 and 0.99 are the old and new defaults of one sampling parameter in Claude's Messages API. Anthropic switched every model to the lower number on May 22, 2025, seeking fewer tool errors and higher-quality answers, and developers could go back by specifying 0.999 themselves. The parameter is the nucleus sampling control, `top_p`.